**Option names in the Claude Agent SDK: TypeScript and Python**

`Options` in TypeScript and `ClaudeAgentOptions` in Python are the two forms of the configuration object that a Claude Agent SDK session accepts. Multi-word fields are camelCase in the first and snake_case in the second, so `permissionMode` corresponds to `permission_mode`. Single-word fields keep one spelling in both languages: `agents`, `hooks`, `skills`, `plugins`, `resume`, `effort` and `sandbox`.

```typescript
const options = { allowedTools: ["Read", "Glob", "Grep"], maxTurns: 8 };
```

```python
options = ClaudeAgentOptions(allowed_tools=["Read", "Glob", "Grep"], max_turns=8)
```